**Server-side fallback in brief**

Server-side fallback retries a request refused by Claude Sonnet 5.6 on the default fallback model. It is in beta on the platforms that support it. Turn it on by sending the `server-side-fallback-2026-07-01` beta header along with this request setting:

```text
fallbacks: "default"
```

The fallback model has to accept the request as well. Claude Sonnet 5, for example, doesn't accept mid-conversation tool changes. The other option is a retry in your client, using the SDK middleware or your own retry.